**Q: When does synthesize-research actually fit?**

The synthesize-research skill, in Anthropic's product-management plugin (GitHub repository anthropics/knowledge-work-plugins), names three situations in its description. The first is having a pile of interview notes, survey responses or support tickets that you need to make sense of. The second is needing to extract themes and rank findings by frequency and impact. The third is wanting to turn raw feedback into roadmap recommendations. A product manager holding a stack of interview notes before a roadmap discussion, for example, would match both the first and the third.